Priya maintains the tooling for a support team whose tickets live on two regional servers. She wants ticket IDs that show up in Claude Code to become clickable, and she plans to capture the server's hostname from the output and drop it into the link.

Claude Code's `footerLinksRegexes` setting, allowed in user or managed settings, renders clickable badges below the input box when a regex matches turn output, but her hostname plan won't work. Captured values are URL-encoded, and the finished URL must share the literal origin written in the `url` template. A capture can fill a path segment or a query value, yet it can never change where the link points. Priya writes the host literally, one entry per server, and captures only the ID:

```json
{
  "footerLinksRegexes": [
    {
      "type": "regex",
      "pattern": "\\b(?<key>EU-\\d+)\\b",
      "url": "https://eu.tickets.example.com/browse/{key}",
      "label": "{key}"
    }
  ]
}
```